**The `not configured` MCP status in Claude Code**

`not configured` is what Claude Code shows in `/mcp`, in `claude mcp list`, and in the `/plugin` manager for a remote Model Context Protocol (MCP) server whose `url` is empty:

```json
{
  "mcpServers": {
    "example": { "type": "http", "url": "" }
  }
}
```

No connection is attempted, and it isn't reported as an error or setup issue, which lets a plugin include a placeholder for a connector you configure later. The `/mcp` detail view reads `No URL configured for this server`. Fill in `url` to connect it.